A user may ask for a TRES Finance report that the built-in tables of the tres-report-create skill (TRES Finance plugin for Claude Code) do not cover. In that case the skill's Step 1b rules out guessing: Claude is to discover the trigger from the live schema through the tres-mcp introspection tools. The authoritative list of all reports an organization supports, tabled or not, comes from the `availableReportTypes` query.